**Type imports for listener files**

`ListenerConfig`, `Email` and `ListenerContext` are the types that listener files import from `"../types"` in the email-agent demo of Anthropic's claude-agent-sdk-demos repository. According to the demo's listener-creator skill, the standard import also serves listeners for the labeled event, while scheduled listeners leave out `Email`.

```typescript
import type { ListenerConfig, Email, ListenerContext } from "../types";

// For scheduled listeners:
import type { ListenerConfig, ListenerContext } from "../types";
```